**Search results content blocks**

Search results are a type of content block on Claude Platform that holds a developer's own search results. Each block carries a source and a title. With these blocks, Claude can cite the developer's material the same way it cites web search results. An application that runs its own search, for example over a set of product manuals, can pass what it finds to Claude in this form.